**Returning a chart or report to a script that Claude is running**

Suppose a custom tool produces a chart as an image block or a report as a document block, and Claude's script is the caller. The Claude API rejects that result, because answers going back to running code can hold only a plain string or blocks of type `text`. Any other block type meets the same rejection. This is the text-only rule of programmatic tool calling (code execution tool `code_execution_20260120` or newer), and it governs the `content` field of every `tool_result` that responds to a call from code.